An employee asks a question in their own words to a tool that covers only their company's documents, and reads Claude's answer as written. Claude Platform classifies that offering as promptable despite the narrow scope, and the same goes for a tool covering a single field. To be non-promptable, the other classification, the tool would need to draw solely on developer-controlled sources, check every reply against those sources, and decline all other requests. This kind of product is called a domain or company-data assistant.